**Test assertion fails on an inherited guest policy**

*Q: My Python test expects the object from `slack_channels.update` to show the `restrict` guest policy we put on the workspace. It never does. Bad test or bad API?*

The test expects too much. In the beta Claude Tag API for Claude Enterprise organizations, `client.beta.organization.claude_tag.slack_channels.update` returns the Slack channel with the settings that it stores, and none that it inherits. A value that comes from the workspace, or from the organization's Slack defaults set by an owner in claude.ai, is absent from that response even though it applies in the channel. Assert only on values stored on the channel, such as `channel.settings.enabled` after sending `settings={"enabled": False}`. The response to a workspace update exposes `workspace.settings.guest_policy`.